Sofia tests a C# app that sends scanned blueprints to Claude. Comparing captured requests before and after an upgrade, she noticed that retried requests looked different: accented letters and plus signs that used to appear as escape sequences were now written plainly. She asked whether something had broken.

Nothing had. Her app uses `BetaRefusalFallbackHandler`, the beta helper in the Anthropic C# SDK that rewrites request bodies for refusal fallback requests. Version 13.19.0, released on 2026-12-09, made those rewritten bodies stop escaping `+`, `<`, `>`, `&`, `'`, backticks and most non-ASCII text as `\uXXXX`. The purpose was to allocate less memory for refusal fallback requests that carry large images and PDFs.

The JSON means the same as before. Sofia's snapshot tests should compare parsed JSON, or be re-recorded, because the raw text of the body differs.